A pull request lands on a Ruby marketplace for vintage furniture. The author needed handling for listings that Claude might decline to describe, so she took a TypeScript sample and rewrote it line by line, guessing at the Ruby method and parameter names. The reviewer cannot tell which names are real.

The fix is to start from the Ruby SDK's own programs. For exact per-language syntax of an Anthropic SDK feature, the reference is the `examples/` directory of that language's repository, not a translation of another language's example. Here that means `https://github.com/anthropics/anthropic-sdk-ruby`.

The feature she was rebuilding is refusal fallbacks, and the Ruby `examples/` directory includes runnable programs for it: client-side middleware registration, fallback state, and the server-side `fallbacks` parameter. Every Anthropic SDK repository ships `examples/`, although the Rust one has no refusal-fallback examples.